**`s3_uri` of a returned `s3_mount` resource**

`s3_uri`, as returned on an `s3_mount` resource (an S3 folder mounted into the sandbox), gives the resolved folder of a Managed Agents session (beta) on Amazon Bedrock. The `{session_id}` template is already filled in, and the value ends in exactly one `/`. For the session `sesn_011CZkZAtmR3yMPDzynEDxu7`, the request and response values compare like this:

```
request:  s3://acme-agents/outputs/{session_id}/
response: s3://acme-agents/outputs/sesn_011CZkZAtmR3yMPDzynEDxu7/
```